# How mcpdo Reaches Its Daemon in MCP Inspector v2

The MCP Inspector is a developer tool for testing Model Context Protocol servers, and `mcpdo` is its command-line tool for working with connections that last longer than one command. Because each `mcpdo` invocation is a separate process, the tool hands its connections to a background daemon called `mcpdod`. Nobody launches this daemon by hand. It comes up automatically when a command first needs it, whether that is `mcpdo connect` or any command aimed at a connection, and no separate start step exists for a user to opt into.

**Transport.** The daemon opens no TCP port, which keeps it out of reach of other machines. On macOS and Linux, clients talk to it over the Unix socket `mcpdod.sock` in the daemon directory, by default `~/.mcp-inspector`. On Windows, clients use the named pipe `\\.\pipe\mcp-conn-<hash>`, whose name is derived from the daemon directory.

**File permissions.** On Unix, the daemon directory is set to mode `0700` when created, or tightened to that mode if it already exists. It has to belong to the user and be a real directory, not a symlink. The socket and the lock file inside are `0600`. These modes keep other non-root users away from the socket, but they do not stop root or any process running under the same account. The Windows pipe has no directory permissions around it, so there the token is the guard.

**Authentication.** Reaching the endpoint is not enough, because each request needs a bearer token and no path skips that check. The daemon compares tokens in constant time and rejects a request line over 1 MiB. When a command offers the wrong token to a running daemon, the command fails loudly, and the running daemon is never replaced.